**`display_name` in `anthropic_skills` items**

`display_name` is a read-only String on each entry of `items` in the `anthropic_skills` data source, part of the Anthropic Terraform provider (`anthropics/anthropic`, public beta). It is a human-readable, single-line label for the Skill with a maximum of 255 characters. The attribute is always set: when it is omitted at creation, it is derived from the `name` in the SKILL.md frontmatter. It is not unique, so two Skills can carry the same label.

```hcl
data "anthropic_skills" "all" {}

output "labels" {
  value = data.anthropic_skills.all.items[*].display_name
}
```